`client.beta.sessions.create` starts a session in Claude Managed Agents (beta) from the Python SDK. A session is a running agent instance within an environment. The call takes the agent's ID in `agent` and the environment's ID in `environment_id`, and the example also sets a `title`. Here `agent` and `environment` are objects returned by earlier create calls:

```python
session = client.beta.sessions.create(
    agent=agent.id,
    environment_id=environment.id,
    title="Quickstart session",
)

print(f"Session ID: {session.id}")
```